A code-review bot logs every 400 response from Claude's Messages API as "malformed request", so when all reviews stop, its maintainer wastes an afternoon inspecting prompts that are fine. The real cause is that a colleague turned off the company's encryption key.

The bot's workspace uses customer-managed encryption keys (CMEK), where the key lives in the company's own key management service (KMS). While that key is disabled, Messages API requests in any workspace that uses it return a 400 error with the code `cmek_key_disabled`.

The handler should look for that code and report "encryption key disabled". The fix is to re-enable the key, then resend the failed reviews, since requests that failed while the key was disabled aren't retried. A different case, where Anthropic can't reach the key, returns a 503 error with the code `cmek_key_unreachable`, which can be retried.